**Synced repository visibility and hosting**

The synced repository visibility rule for organization plugin marketplaces (Claude Team and Enterprise plans) allows only private or internal repositories on github.com and gitlab.com. Public repositories aren't supported. Four kinds of host can serve a synced marketplace: github.com, GitHub Enterprise Server, gitlab.com, and a self-managed GitLab instance. An attempt to add a public gitlab.com project fails with the message "Failed to create marketplace. Try again."